Product managers at a gardening-advice app want a history page showing how their assistant's definition has changed over time. The developer searches for a dedicated permission to read that history and finds none.

With Claude Managed Agents on Claude Platform on AWS, the AWS IAM action `aws-external-anthropic:GetAgent` already includes it, since it authorizes both the agent and its version list:

```text
POST /v1/agents                CreateAgent
GET  /v1/agents                ListAgents
GET  /v1/agents/{id}           GetAgent
GET  /v1/agents/{id}/versions  GetAgent
POST /v1/agents/{id}           UpdateAgent
POST /v1/agents/{id}/archive   ArchiveAgent
```

The history page needs `ListAgents` to show the choices and `GetAgent` to open one and list its versions. Editing and archiving stay with roles that hold `UpdateAgent` and `ArchiveAgent`. These actions also authorize requests sent with the `anthropic-beta` header, and CloudTrail treats all five as Data events (high-volume data-plane operations).